The on-demand webinar "Scaling development with remote agents: Best practices and deep dive with Augment Code" lists "economic unlock strategies" among the things that viewers will learn. Under that label, Augment Code and Anthropic cover two topics. One is parallel agent execution, and the other is the business impact of adopting remote agents, which are AI agents running in the cloud.